A newly published skill can be absent from the `/` list in Claude Desktop on 3P until the user sends the first message. Unpinned plugin marketplaces normally sync at launch, roughly every 10 minutes, and on opening a new session, **Plugins**, or **Settings**, while pinned ones wait for the new pin to reach the device. Some unpinned marketplaces are checked no more than once every five minutes when a user opens or returns to a new session or opens Plugins or Settings. That limit applies where the marketplace's `credentialKind` is `"userGit"` or `"credentialHelper"`.